An unfamiliar marketplace in a plugin event does not mean that two ID schemes are in play. Some marketplaces, for example one holding plugins published by Anthropic, can be named on the Compliance API Activity Feed while staying off the Claude Enterprise Plugins API's marketplace list. Plugins, versions and marketplaces keep one set of IDs across the feed and the Plugins API, so handle the unlisted case without translating anything.